**Q: For reading a long article with Claude's browser tools in the Messages API, I think `get_page_text` is the intended tool. Am I right?**

You are. The `get_page_text` tool returns the page's visible text content as plain text, and it prioritizes article content. It is suited to articles, documentation and other text-heavy pages. Its input has one optional field, `tab_id`, and it acts on the active tab when that field is omitted. The `read_page` tool serves a different purpose: it returns a structured accessibility tree with element references for targeting later actions, while `get_page_text` delivers plain text.